When reviewing who can get into a self-hosted Claude Managed Agents server through single sign-on, ask two questions about each `auth.issuers` entry. Do an existing application's tokens travel anywhere else? If so, its client ID does not belong among the allowed `aud` values in `audiences`, because the server takes such a token from any holder. Should every person able to obtain a token for the audience have access? If not, leave out the fallback role for callers whose groups match nothing in `roles`, which is the field `default_role`.